The workflow called retrying refused batch requests on Claude Platform resends requests that ended in `refusal` to a different model. From the Opus, Sonnet and Haiku families, Anthropic lists six supported models: three Claude Opus models (`claude-opus-5`, `claude-opus-5-5`, `claude-opus-5-6`), two Claude Sonnet models (`claude-sonnet-5-5`, `claude-sonnet-5-6`) and one Claude Haiku model (`claude-haiku-5-5`).